Position 0 of a rendered Claude prompt is occupied by the tool definitions, ahead of `system` and `messages`. Prompt caching is a prefix match, so a difference at that position invalidates everything that follows. This makes one pattern especially costly in Claude API code:

```python
tools=build_tools(user)
```

Here `build_tools` represents application code that picks tools for a user. When the resulting set varies from user to user, nothing caches across users.